Parsing code that an unauthenticated attacker can reach with no action from a victim, described as pre-auth 0-click, goes to the top of the list. The ordering follows from weighing each candidate by its code complexity multiplied by its exposure. Claude is instructed to prioritize this way when finding default-reachable but unused code in Default Attack Surface Reduction, the first stage of the Claude Security plugin's attack-surface-analysis pipeline.